The mock interviewer at a coding bootcamp is built on Claude. It asks a student several questions, probes the answers, and closes with feedback. The developer has collected fifty practice sessions and wants a score, but has not said what the score attaches to.

That choice has to come first, because an eval with multi-turn conversations as inputs can grade three different things. It can grade the final response only, which here is the closing feedback. It can grade each assistant turn independently, meaning every question and follow-up. Or it can grade the trajectory, the session taken as a whole. Pin one down before writing the grader. Unless per-turn scores are explicitly wanted, default to the conversation outcome, since a turn can look fine alone while resting on an earlier wrong turn.